**Error rules for `temperature`, `top_p` and `top_k` by API version**

The three parameters follow one rule on Claude API version `2026-10-21` and a narrower one on versions before it.

| API version | Condition for a 400 error |
| --- | --- |
| `2026-10-21` | The request includes any of the three parameters |
| Earlier versions | One has a non-default value, and the model is Claude 4.7 or later or Claude Mythos Preview |

Anthropic recommends omitting all three and guiding the model through prompting.